**Troubleshooting: a skill in Claude has no "Share" button**

Skills give Claude specialized knowledge and workflows. In a Team or Enterprise organization, members can share skills with colleagues when an owner has enabled sharing. If the "Share" button is missing, go through these causes.

**Cause 1: no sharing toggle is enabled.** The button appears only when at least one sharing toggle is on. An owner enables the toggles in Organization settings > Skills. There are two of them, and their starting states differ:

| Setting | Applies to | Default |
|---|---|---|
| Skill sharing | Team plans | On |
| Skill sharing | Enterprise plans that haven't set a skills preference | On |
| Skills and skill sharing | Organizations with HIPAA readiness or other regulated configurations | Off, and an admin can enable them |
| Sharing with groups | Enterprise plans only | Off |

**Cause 2: the organization has a regulated configuration.** With HIPAA readiness or another regulated configuration, skills themselves start turned off along with skill sharing. Both remain unavailable until an admin enables them.

**Cause 3: your custom role lacks a capability.** When an organization uses custom roles, the organization-level toggle is only one of two requirements. Your role must also have the Share skills with groups capability enabled.

**A related symptom: the button works, but a group is missing.** A group shows up as a sharing option only if an organization owner has turned on its Share resources with this group visibility setting.

**Whom to ask.** If you don't see the option to share, or a group you expect is absent, check with your organization owner.